Emeka shrank his screenshots to 1280x720 before sending them, and now his accounting agent's clicks all land up and to the left of their targets on a larger monitor. Anthropic's May 2026 computer use guide, covering the Claude 4.6 family and Opus 4.7, explains the missing step. After a resize, the model returns click coordinates in the display resolution the developer specified, and the developer must scale them back to the actual screen resolution before executing the click:

```python
# Your screen is screen_w x screen_h
# You sent a screenshot resized to display_w x display_h
scale_x = screen_w / display_w
scale_y = screen_h / display_h

screen_x = int(api_returned_x * scale_x)
screen_y = int(api_returned_y * scale_y)
```

On Emeka's 2560x1440 screen both factors are 2, so a returned point of (400, 300) becomes (800, 600). Anthropic warns that skipping this step, or setting `display_width_px` and `display_height_px` to values that don't match the sent image, leaves every click consistently offset.